**Troubleshooting: Desktop Extensions Turned Off in Claude Desktop**

These entries apply to Team and Enterprise organizations whose Owner or Primary Owner uses the desktop extension allowlist, the list of desktop extensions that members may use.

**A user sees a message listing extensions that were turned off.**
This is expected after the allowlist is enabled. The Claude desktop app turns off any installed extension that isn't on the list and tells the user which ones. The extensions are still installed.

**The Owner added the extension, but it is still off.**
Find out how it was installed. An extension that came from the in-app registry turns back on the next time the app checks the allowlist, and no reinstall is needed. Only registry installs recover this way.

**The extension was installed from a file.**
It stays turned off. An Owner uploading the very same file as a custom extension doesn't change that. The fix is on the user's side: install the allowlisted copy from the registry.

**Even allowlisted extensions are off, and nothing new installs.**
On the Enterprise plan, check whether "Block all desktop extensions" is chosen under the allowlist switch. That option turns off installed extensions, including those on the list, and stops new installs.

**The allowlist doesn't populate the available registry.**
Look at Enterprise policy controls set at the user-machine level, which take precedence over the in-app allowlist. Make sure that neither `isDesktopExtensionDirectoryEnabled` nor `isDesktopExtensionEnabled` has the value "false".